Submitted at noon on Monday, a group of asynchronous Claude requests will most likely be done by 1 p.m., but it may take until noon on Tuesday. Its results can be fetched for 29 days starting from that Monday, the day of creation. This schedule follows from the timing rules of the Message Batches API on the Claude API: most batches complete within an hour, none runs beyond the 24-hour maximum, and availability of results is measured from batch creation.